Workspaces apply without trouble for the DevOps lead at an e-bike firmware vendor. The moment she adds a machine identity for her release pipeline, the same key is refused.

Her key is an Admin API key, and the Anthropic Terraform provider can't use it for identity resources on the Claude API. Five types sit behind endpoints that need an `org:admin` token:

- `anthropic_service_account`
- `anthropic_workspace_service_account`
- `anthropic_federation_issuer`
- `anthropic_federation_rule`
- `anthropic_federation_rule_workspace`

Switching to a workspace-scoped Developer API key wouldn't help, since that key is rejected for these types too. She has two working options: a federation profile whose rule has `org:admin`, or a login with `--scope org:admin`. The user or service account behind the credential needs the admin organization role. A few changes still need the Claude Console, such as managing a federation rule that itself grants `org:admin`.